Aiko is writing a launch script for an agent that prepares spreadsheets for her event-planning app. She wonders how many separate requests it takes to set up the instructions, the tools and the spreadsheet ability, and what happens when she edits the prompt later.

In Claude Managed Agents, as mapped by the launch-your-agent skill, an agent (its name, model and system prompt) is created with one call:

```
POST /v1/agents
```

Agents are versioned, so Aiko's later prompt update produces a new version. Several other pieces are part of the same agent-create call: tools with their permission policies (`tools[]`), skills (`skills[]`, such as xlsx/docx/pptx/pdf or custom ones), and a multiagent setup of a coordinator plus a roster (`multiagent`).

The skill records these in `agent.json`. It adds `multiagent` to that file only when it is earned.